An IT administrator named Helen assumes that the administrator version of a Zoom viewing permission includes everything in the ordinary version. Her reporting script lists shared spaces and also looks up details about chat files, and she wants to check that assumption before choosing.

The assumption fails on one call. In the classic OAuth scopes reference of the Zoom plugin, part of Anthropic's knowledge-work-plugins repository, the permissions `chat:read:admin` and `chat:read` carry the same description, "View Chat Message Info". The admin scope lists six APIs: List custom emojis, List shared space channels, Get a shared space, List shared space members, List pinned history messages of channel, and List shared spaces. All six are also under `chat:read`, which has a seventh, Get file info.

For the file lookup, Helen therefore turns to `chat:read`, since Get file info appears only there.